A quality assurance lead at a drug sponsor learns that an analyst wants to use an AI-produced result in a regulatory submission. He needs to know the tool's status and how a reviewer could check the work.

Anthropic states that Claude Science is not a validated system. In GxP-regulated settings, organizations typically deploy it in research, analysis, and draft-support roles, with a qualified scientist or reviewer approving every output before it enters a validated record, a regulatory submission, or a publication.

The reviewer has material to work from. Every Claude Science artifact carries four-layer provenance: description, code, conversation, and environment snapshot. Together these record how each result was produced. Anthropic advises pairing the deployment with the organization's own CSV/CSA (computer system validation/computer software assurance) assessment of the surrounding process, and its account team can share how other sponsors and research organizations have approached this.